**What a retrieved Claude message batch contains in Python**

Printing a batch fetched from the Message Batches API displays its identity, timing, progress and result location together. In the output of the Claude Cookbook's October 8, 2024 tutorial, identity came from `id` and from `type`, which held `message_batch`. Timing came from `created_at`, `ended_at`, `expires_at` and `cancel_initiated_at`. Progress appeared in `processing_status` and `request_counts`, and `results_url` was the field for the results address. The Anthropic Python SDK, called through `client.beta.messages.batches`, printed this object under the class name `BetaMessageBatch`.